**Q: If I define a function as a tool, does Claude run it for me?**

Not if it is a client tool. The Claude API's `tools` parameter covers two types, client tools and server tools. For a client tool, the model may return a `tool_use` content block with the input that it generated:

```json
{
  "type": "tool_use",
  "id": "toolu_01D7FLrfh4GYq7yT1ULFeyMV",
  "name": "get_stock_price",
  "input": { "ticker": "^GSPC" }
}
```

You run the tool with that input, then optionally return the result in a `tool_result` block in a subsequent `user` message:

```json
{
  "type": "tool_result",
  "tool_use_id": "toolu_01D7FLrfh4GYq7yT1ULFeyMV",
  "content": "259.75 USD"
}
```

This flow describes client tools only. Each server tool, such as the web search tool, has its own behavior.